A game studio's localization agent hands each language to a helper agent. After a network drop, the client catches up on old events and starts an export job for a helper that has already shut down.

In Claude Managed Agents, those helpers are subagents, each working in a thread of the session. The async tools setting, chosen when the session is created, covers subagents too, and their waiting calls reach the session stream as they come. A client that reconnects reads missed events with `client.beta.sessions.events.list(session.id)` in Python and starts the allowed custom tool calls that have no result. That check looks only at results, so it can pick up a call whose subagent thread has terminated.

The remedy is to track `session.thread_status_terminated` events alongside the result events. With that record, the studio's client can drop calls that belong to ended threads instead of starting them during the replay.